**Keeping data versus ending code quickly on self-hosted Claude Managed Agents**

Saving a session's output and halting its code pull against each other. Copying the session's files takes time during which the sandbox's code continues to run. Skipping the copy can cost the files: an ended session's files can be deleted when its sandbox is stopped, and a `Terminating` Kubernetes pod can take `/workspace` with it. For that reason, the copy decision comes ahead of a manual sandbox stop on a self-hosted Claude Managed Agents server. Memory edits not yet uploaded by the worker are lost in that procedure.